**Erasing the right stack when two share a machine**

Two teammates share a development machine. One runs self-hosted Claude Managed Agents with Docker Compose for a travel itinerary builder, under a Compose project name that she chose, `tripdemo`. The other kept the default setup. She wants to erase only her own agents, sessions, and files.

The standard delete commands filter volumes with `label=cma-server.project=cma-server`. With a custom project name, running them unchanged can delete another stack's data. She makes two adjustments: she exports her name as `COMPOSE_PROJECT_NAME`, and she replaces the `cma-server` that follows `project=` with that name.

```bash
export COMPOSE_PROJECT_NAME=tripdemo
docker compose down --remove-orphans -v
docker volume rm $(docker volume ls -q --filter label=cma-server.project=tripdemo)
```

The `down` command deletes the database, and `docker volume rm` deletes the session volumes. The label key `cma-server.project` stays as it is. The erasure is permanent.